Internal code execution is the dividing line between older and newer web tools in the Claude API. From the `_20260209` versions onward, web search and web fetch use it to filter search results dynamically, and that dependence leaves them outside Zero Data Retention (ZDR) in their default setup. The basic tools, `web_search_20250305` and `web_fetch_20250910`, are ZDR-eligible. Eligibility does not bind third parties, though. Parameters included in a URL that Claude fetches might still be kept by whoever publishes the site.